A list walk, meaning a pass through every page of `GET /v1/compliance/apps/sessions/local` using `next_page` cursors, should finish within 24 hours of its start. The Claude Enterprise Compliance API does not reject an older cursor. It re-evaluates that cursor against the current retention boundary, which means local sessions (those from users' machines) whose oldest retained activity is about to age out of the retention period can be skipped.